Greenhouse growers stopped receiving the plain-language alerts that a farm-monitoring startup builds from humidity and soil readings. Two workers produce them through the Claude API. One names `claude-3-haiku-20240307` and the other names `claude-3-5-haiku-20241022`, and both log a 404 `not_found_error` from the Messages API.

Both models are retired, so retrying cannot help. Claude Haiku 3.5 was retired on February 19, 2026, and Claude Haiku 3 followed on April 20, 2026. Anthropic recommends the same replacement for each, so both workers get one new value:

```text
claude-3-haiku-20240307    -> claude-haiku-4-5-20251001
claude-3-5-haiku-20241022  -> claude-haiku-4-5-20251001
```

After the swap to `claude-haiku-4-5-20251001`, the team should test the alerts against real sensor data. The retirement dates hold on Anthropic-operated platforms, while partner-operated ones such as Amazon Bedrock keep their own schedules.